# Self-test: who writes what in a tool runner definition?

The tool runner (beta) in the Claude SDKs runs tools when Claude calls them. Each tool has a name, a description and a JSON schema for its input. Try each problem before reading the answer.

**1. A Java input class is called `CalculateSum`. Where do you set the tool name?**
You do not set it. The Java SDK snake-cases the class name, giving `calculate_sum`. It derives the schema and the input parsing from the same class and marks the tool `strict: true` (strict tool use).

**2. Which two annotations describe a Java tool?**
`@JsonClassDescription` on the input class describes the tool, and `@JsonPropertyDescription` on each public field describes a parameter. A `BetaRunnableTool` then pairs that class with the function to run.

**3. C# also has a `BetaRunnableTool`. What do you fill in?**
Three properties: `Name`; `Definition`, a `BetaTool` with its own `Name`, `Description` and `InputSchema`; and `Run`, the delegate invoked when Claude calls the tool.

**4. Write a C# schema for two required numbers.**

```csharp
InputSchema = new InputSchema
{
    Properties = new Dictionary<string, JsonElement>
    {
        ["a"] = JsonSerializer.SerializeToElement(new { type = "number" }),
        ["b"] = JsonSerializer.SerializeToElement(new { type = "number" }),
    },
    Required = ["a", "b"],
},
```

C# states the schema explicitly, one serialized element per parameter.

**5. What schema does this Go struct produce?**

```go
type CalculateSumInput struct {
	A int `json:"a" jsonschema:"required,description=First number"`
	B int `json:"b" jsonschema:"required,description=Second number"`
}
```

The generated `input_schema` has `"type": "object"` and `"required": ["a", "b"]`. Properties `a` and `b` have `"type": "integer"` and keep the descriptions "First number" and "Second number".